# Design note: running Managed Agents on Claude Models on Google Cloud (Anthropic managed)

**Context.** We plan to run Managed Agents sessions on the Google Cloud platform that Anthropic operates, using a self-hosted sandbox, which is served by a worker process that we run ourselves. This note records the platform limits that shape the build.

**Worker.** Self-hosted sandboxes are in beta here. The usual shortcuts are missing: `ant beta:worker` isn't supported, and neither are the SDK worker helpers. We will write our own worker against the Environments Work endpoints, and the schedule includes that work.

**Authentication.** The worker signs in with Google Cloud credentials. An environment key is not used on this platform, so we drop that item from the secrets plan.

**Memory.** Sessions on a self-hosted sandbox here can't use memory stores. No agent in this design may depend on one.

**MCP connectivity.** MCP tunnels are not supported on this platform, so the proposal to use a tunnel is removed.

**Notifications.** Managed Agents webhooks are unconfirmed here. We will check whether the webhooks documentation names this platform, and if it doesn't, test them before any component depends on them.

**Model.** We want fast mode for these agents. In Managed Agents on this platform only Claude Opus 5.5 has it. Claude Fable 5.2 and Claude Mythos 5.2 offer fast mode here in Messages API requests, which doesn't cover agent sessions, so the agent model is Claude Opus 5.5.